**Q: Two odd things with Zoom Team Chat: on one app OAuth succeeds but messages won't send, and on another a call works in curl but not in the browser. Any shortcuts?**

Both symptoms appear in the fast decision tree of the Team Chat runbook that ships with the partner-built Zoom plugin in anthropics/knowledge-work-plugins. When OAuth works but sends fail, the runbook blames wrong scopes or an app type mismatch. It distinguishes a user type (Team Chat API, user OAuth) from a bot type (Chatbot API, client credentials), so confirm which one you built. When a call works by curl but fails in the browser, the runbook attributes it to a blocked client or cached old JavaScript.